Having just added a YouTube analytics plugin to Claude, a beekeeper named Ingrid is unsure what comes next. She has a channel about hive care and simply wants to get from a fresh install to a first useful answer.

The plugin she added, Windsor.ai for YouTube & Video, made by Windsor.ai, includes a component for this stage called video-get-started. Its job is to set up the plugin and get the user to a first answer. That setup includes signing in to the Windsor.ai video MCP server and then either connecting a YouTube channel or following public YouTube channels. Ingrid would sign in and connect her own hive-care channel. If she is interested in other beekeepers' public channels, the following option covers them. Once set up, the plugin offers read-only YouTube channel analytics inside Claude.